# Case study: a `completed` workflow run with a hole in its report

This hypothetical case uses Claude Managed Agents (beta), in which an agent can write a workflow, a program that runs many agents, and start a workflow run to execute it.

**What the team saw.** They asked an agent to compare a large set of supplier quotes. The `workflow_run.created` event showed the run's name, description and phases as it started. A phase is a named stage of a run, and this one had two: "Read the quotes" and "Rank the suppliers." The team tracked progress by the phase events, and the run ended `completed`. One batch of quotes was absent from the ranking.

**How the run was built.** In the first phase the program fanned out, running many agents at the same time. They worked with the same files in the session's sandbox. The program passed their results on to a ranking agent in the second phase.

**What happened.** One reading agent failed. The server ran it once more on a new thread, as it usually does, and the remaining agents kept working during the retry. The second attempt failed too. At that point a program can handle the failure or let it end the run, and this program handled it and moved on without that batch.

**Why the status misled them.** A run whose program handles a failure can still finish as `completed`, so that status doesn't prove that every agent succeeded.

**What they changed.** The team now tells the agent that the session runs to report what failed in each run.